Asked what she wants from a letter to an ex-employee who kept a company laptop and an unrepaid advance, a clinic owner tells her in-house lawyer, "I just want this resolved."

That answer is too vague for the demand-intake skill in the litigation-legal plugin of Anthropic's claude-for-legal repository. Its desired-outcome question requires specific asks, not "resolution". The skill's examples are payment of $X by date Y, cessation of specific activity Z, cure within N days and return of specific property.

When a demand has multiple asks, the skill says to order them as primary versus fallback. The lawyer therefore goes back to the owner for an amount, a date and the item to be returned, and for a decision on which request comes first. Desired outcome is one of the eight core questions that the skill always asks.